**Where does my Anthropic API key go when I curl the batches endpoint on Claude Platform on AWS?**

The curl example for creating a Message Batch on Claude Platform on AWS doesn't use an Anthropic API key. It signs the request with AWS Signature Version 4 (SigV4), using your AWS credentials. These options do the work:

```bash
--aws-sigv4 "aws:amz:$AWS_REGION:aws-external-anthropic" \
--user "$AWS_ACCESS_KEY_ID:$AWS_SECRET_ACCESS_KEY" \
-H "x-amz-security-token: $AWS_SESSION_TOKEN"
```

The `--aws-sigv4` value carries your region and ends in `aws-external-anthropic`. The access key ID and secret access key go to `--user`, joined by a colon. The session token travels separately in the `x-amz-security-token` header. Together these replace the `Authorization: Bearer $ANTHROPIC_API_KEY` header used when calling `api.anthropic.com` directly.